**Scheduled task (Claude Code)**

A scheduled task is a prompt that Claude Code runs automatically, for example on a recurring interval or once at a set time. There are three kinds, distinguished by where they run:

* A cloud scheduled task runs as a cloud session, in a cloud sandbox.
* A Desktop scheduled task runs on your machine through the Desktop app.
* A session-scoped scheduled task runs inside an open session, for example with `/loop`.